Anthropic's handling of a filed copyright infringement notice has three steps for the person who filed it. Where possible, Anthropic confirms that it received the notice, reviews the notice, and tells the filer its decision. This applies to notices alleging that someone using Claude is infringing a copyright. The commitment carries the qualifier "where possible", so it is not an unconditional guarantee.